# Questions and Answers: Screening and Tracking in grant-rfp-writer

*These answers describe the grant-rfp-writer skill in Anthropic's Small Business plugin.*

**Does the owner see every solicitation in a daily feed?**
No. Almost none of a daily feed is relevant, so it is screened first through six checks ordered from cheapest: eligibility category (entity type and set-aside status), NAICS or program area, geography (place of performance or service area), dollar size against realistic capacity at both floor and ceiling, deadline feasibility, and incumbent presence. The eligibility check alone eliminates most of the list.

**How often are feeds checked?**
High-volume commodity feeds such as DIBBS, the Defense Logistics Agency bid board, are checked daily because speed is the whole advantage. Grants and most contracting are checked weekly, as grant cycles move slowly. Agency forecasts are reviewed quarterly, which the skill considers sufficient to get ahead of a solicitation.

**What happens to an opportunity once it has been touched?**
It stays in one pipeline record with one of seven states: Watching (forecast or anticipated, not yet posted), Reviewing (posted, go/no-go in progress), Pursuing (go decision made, drafting), Submitted (with date and confirmation), Won (post-award obligations now apply), Lost (with the debrief if one was taken), or No-bid (declined, with the reason).

**Why write down why a bid was declined?**
According to the skill, no-bid reasons are the most valuable column in the record. Nearly every solicitation comes back annually, and with the earlier reasoning on file the next decision takes ninety seconds rather than an evening.